**Why the history is fetched second**

Fetch a session's past events and only then connect, and an event that occurs between those two steps is in neither place, because a Claude Managed Agents stream never resends what happened before it opened. Reversing the order closes that window. On every connection, the Python reference client for async tools opens the stream, then lists the history and discards entries that lack a `processed_at` value. In code, `events.list` is nested under `events.stream`.

```python
with client.beta.sessions.events.stream(session.id) as stream:
    history = [e for e in client.beta.sessions.events.list(session.id) if e.processed_at]
    for event in itertools.chain(history, stream):
        ...
```